`cache_control` blocks, which mark prompt content for prompt caching, can be included in Message Batches API requests. A hit is not guaranteed, however. Batch requests are asynchronous and can be processed concurrently and in any order, so cache hits are provided on a best-effort basis. Repeating an identical block in every request improves the likelihood, as with this `system` entry in Python:

```python
{
    "type": "text",
    "text": "<the entire contents of Pride and Prejudice>",
    "cache_control": {"type": "ephemeral"},
}
```